**Q: After I open a Claude Managed Agents session from Python, how do I read its identifier and its state? A snippet would help.**

Both are attributes of the object that `client.beta.sessions.create` returns: `session.id` and `session.status`. Given an `agent` and an `environment` you created earlier, the pattern is:

```python
session = client.beta.sessions.create(
    agent={"type": "agent", "id": agent.id, "version": agent.version},
    environment_id=environment.id,
    async_tools={"type": "enabled"},
)
print(session.id, session.status)
```

The `agent` argument here is a reference object carrying the agent's ID and version, `environment_id` takes the environment's `env_` ID, and `async_tools` is set to `{"type": "enabled"}`. The agent has to exist before this call, because a session points to an agent made with `client.beta.agents.create`.